`inline_agents` is set separately in each of the two blocks of a `multiagent_20261001` config in Claude Managed Agents (beta). The `subagents` block governs direct delegation and the `workflows` block governs workflow runs. Giving the key the value `{"type": "disabled"}` in both limits the lead agent to the agents named in `predefined_agents`. In this Python SDK fragment, `reviewer` is an agent created earlier:

```python
multiagent={"type": "multiagent_20261001",
            "subagents": {"type": "enabled", "predefined_agents": [reviewer.id, {"type": "self"}],
                          "inline_agents": {"type": "disabled"}},
            "workflows": {"type": "enabled", "predefined_agents": [reviewer.id],
                          "inline_agents": {"type": "disabled"}}},
```